**Q: I read that the Python Agent SDK ignores `CLAUDE.md` and `settings.json` unless you opt in. So why would my agent be picking them up?**

That default was temporary. Claude Agent SDK for Python 0.1.0 did stop automatically loading filesystem settings: the settings files `settings.json` and `CLAUDE.md`, slash commands and subagents. The behavior lasted only until 0.1.53. From 0.1.53, filesystem settings loaded unless the developer opted out, which explains what you see on a recent version.

To opt out, use version 0.1.60 or later and pass an empty list to `setting_sources`, the option that chooses which settings locations to load:

```python
from claude_agent_sdk import ClaudeAgentOptions

options = ClaudeAgentOptions(setting_sources=[])
```